`typeId` on the TRES Finance `subTransaction` query refers to a rollup rule's id only when it is paired with a rollup `type`. A rollup rule consolidates repetitive sub-transactions into one entry per interval. The tres-rollup-rules skill in the TRES Finance plugin for Claude Code uses this pairing to inspect what an existing rule produced:

```graphql
type_In: ["rollup", "rollup_fee"], typeId: "<rule_id>"
```

The placeholder `<rule_id>` is replaced with the id of the rule being inspected.